**Two readers, one postmortem**

The postmortem-report skill in Anthropic's "Ship Your First Managed Agent" workshop sample (repository anthropics/cwc-workshops) has an agent produce an incident PDF in its own sandbox, without a template to fill in. The design has to satisfy two readers, and the skill sets a different test for each.

| Reader | The skill's test |
|---|---|
| Director | Understands the event in one minute |
| Engineer | Can check every claim |

The shortest required element suits the first test. A headline comes first on the skill's list of contents, together with a summary of three or four sentences.

The second test is served by the detail demanded for each root cause, which has four parts:

- a timeline in UTC
- the evidence that proves the cause
- what was ruled out
- the fix

The chart requirement also deals in checkable material. The report needs one chart or more drawn from real data, and the agent has to compute it in its script from the log file `/mnt/session/uploads/app.log`. As examples, the skill offers p99 latency or error rate per minute for each paged service, meaning each service that triggered an on-call alert. Deploys must be marked on the chart.

Both readers receive the same document, which also lists action items. An action item is complete under the skill only when it has both an owner team and a priority.